**Our developers switch models in Claude Code. Does the Analytics API split token usage per model or lump it together?**

It splits it. Each Claude Code Analytics API record includes `model_breakdown`, an array in which every Claude model used gets its own entry. An entry has three parts: `model` holds the model identifier, `tokens` holds four counts (`input`, `output`, `cache_read` and `cache_creation`), and `estimated_cost` holds the cost estimate for that model.

```json
"model_breakdown": [
  {
    "model": "claude-opus-5-6",
    "tokens": {
      "input": 100000,
      "output": 35000,
      "cache_read": 10000,
      "cache_creation": 5000
    },
    "estimated_cost": {
      "currency": "USD",
      "amount": 113
    }
  }
]
```

This example has a single entry for `claude-opus-5-6`. Loop over the whole array rather than reading only the first element, since a record with two models has two entries. The `amount` is in cents.